**Four match-day files, two with an origin record**

After every game, an amateur football league's app asks Claude for an animated MP4 of passing patterns, an SVG heat map, a PDF match report, and a plain text summary. Inspecting the downloads, the developer finds an origin record in the first two files and none in the others, and suspects a bug.

The split follows file format. On the Claude API, files from the code execution tool receive C2PA Content Credentials (a signed metadata manifest) when downloaded through the Files API, but only in supported formats, which include:

- Images: PNG, JPEG, GIF, WebP, TIFF, HEIC, AVIF, SVG
- Video: MP4, MOV
- Audio: MP3, WAV, FLAC, M4A

PDFs, text files, and office documents are not supported for signing, so the report and the summary will always arrive without a credential.